Account-level work in Checkly covers members, entitlements and environment variables, and an agent has a set of tools for each. Members are handled by `list-account-members` and `invite-account-member`, and entitlements by `get-account-entitlements`. For account environment variables, the tools are `create-account-environment-variable`, `get-account-environment-variable` and `list-account-environment-variables`. These six account tools are supplied by the official Checkly MCP (Model Context Protocol) server that the Claude marketplace lists as the "Checkly" plugin, named Checkly MCP.